**Recipe: pointing a Rust application at a cloud platform that serves Claude**

The Anthropic Rust SDK (crate `anthropic`, beta) has a client for each cloud platform. Getting one takes two moves: enable the platform's Cargo feature, an optional part of the crate, and then import its module from `anthropic::platforms`.

**Step 1. Find your row.** Five features cover six entries, because `bedrock` serves both Amazon Bedrock variants.

| Platform | Feature | Module |
| --- | --- | --- |
| Amazon Bedrock (`bedrock-mantle`) | `bedrock` | `bedrock_mantle` |
| Amazon Bedrock (`bedrock-runtime`) | `bedrock` | `bedrock` |
| Claude Platform on AWS | `aws` | `aws` |
| Claude Models on Google Cloud (Google managed) | `vertex` | `vertex` |
| Claude Models on Google Cloud (Anthropic managed) | `google-cloud` | `google_cloud` |
| Microsoft Foundry | `foundry` | `foundry` |

The Anthropic-managed Google Cloud row has two spellings: the feature is hyphenated, and the module has an underscore.

**Step 2. Enable and import.** After `cargo add anthropic --features vertex`, the Google-managed client is built like this:

```rust
use anthropic::platforms::vertex;

#[tokio::main]
async fn main() -> anthropic::Result<()> {
    let client = vertex::ClientBuilder::from_env()
        .region("global")
        .project("my-project")
        .build()?;
    Ok(())
}
```

**Step 3. Add unrelated features separately.** The choice of TLS library has its own switch. To use the operating system's library where the SDK would use rustls, run `cargo add anthropic --features native-tls`.

**Step 4. Look up anything else.** Anthropic's guide tabulates only part of the crate's features, and https://docs.rs/anthropic lists the rest.